**Retrieving the text of a Word file added to a project**

A Word file starts out as a file on someone's computer, which makes Download file content look like the natural Compliance API call. When claude.ai has converted that file to text on adding it to a project, the right call is Get project document content. The Claude Enterprise attachment list shows the converted item as `text/plain`, with an ID starting `claude_proj_doc_`, because it is now a plain-text attachment of type `project_doc`.